**Comparison: Dashboard Access and Developer Support in the Cashfree Connector**

The Cashfree connector joins Claude to Cashfree, and its Claude marketplace listing says it is built for two purposes: operational visibility and developer workflows. The listing describes dashboard access and wider API support in different tenses, which makes them worth comparing.

**Dashboard access.** This side is written as something a user can do on connecting. The listing says the connector provides access to merchant dashboard data without jumping between tools or dashboards. The data it names covers payments, orders, refunds, settlements, payouts, payment links, reconciliation reports, transaction activity and workflows.

Reports offer a concrete case. Reconciliation reports are among the data types named, and the connector's tool list includes four reporting tools: `generate_recon_report`, `generate_summary_report`, `get_report_status` and `download_report`. Two of these names refer to generating a report, one to checking a report's status and one to downloading a report.

**Wider API support.** This side is written as ongoing. In the listing's words, the connector "is evolving beyond dashboard actions" to support the full suite of APIs used in real-world integrations. Five API families are named: Cashfree, Payouts, SecureID, PPI and Partners.

Payouts appear on both sides of the comparison, once as a type of merchant dashboard data and once as the name of an API family that the connector is evolving to support.